Sharing your own screen in the Zoom Video SDK for Windows begins with `sdk->getShareHelper()->startShareScreen(monitorId)` and ends with `sdk->getShareHelper()->stopShare()`, so both actions belong to the share helper. Sending a chat message to all participants is done with `sdk->getChatHelper()->sendChatToAll(msg)`, through the chat helper. Sending a command to all participants has its own route, `sdk->getCmdChannel()->sendCommandToAll(cmd)`, through the command channel.